The tres-invoice-bill-matching skill in the TRES Finance plugin for Claude Code tells Claude never to run a mutation, meaning a GraphQL operation that changes data, without explicit approval from the user. Claude is to show a summary table first, covering Transaction, Invoice/Bill, Payment Account, Fiat alignment and Sync. It then asks "Apply these changes?" and goes ahead only on a clear yes.